Once the judge gives up on a raised goal that has stalled and returns to a result already proved, workers are no longer aimed at the stalled statement. The only questions that may still go out in that step are verify queries, the independent checks of a written proof, and only those that the audit rule still demands for the proved goal. After that one audit wave the run concludes. Anthropic's math-proof plugin sets this limit in the plan brief of its `/math-proof:siege` skill.